The invocation logging service that Amazon Bedrock provides is the tool for logging Claude traffic on the `bedrock-runtime` endpoint, which serves the `InvokeModel` and `Converse` APIs. Once you turn it on, it logs prompts (what your application sends to the model) and completions (what the model returns) associated with your usage. Switching the service on does not open that content to Anthropic, and it does not open it to AWS.